**Q: We stamp a fresh UUID into every Claude API prompt. Problem for caching?**

Yes, if any content you want cached comes after it. Values that differ on every request, such as UUIDs, timestamps and random IDs, should be eliminated from the prompt or moved to its very end.

The Claude API builds its prompt cache key from the exact bytes of the rendered prompt up to each breakpoint, meaning each block with a `cache_control` marker. A new UUID guarantees different bytes at its position on every call, which invalidates all breakpoints at or after that position. Dropping the value removes the problem entirely. When the prompt really must contain it, placing it at the very end, past the last breakpoint, leaves the cached prefix byte-identical from one request to the next.